A developer who wants a service to appear in Claude as a live interface, such as a dashboard or task board that users operate inside the chat, is building an interactive connector. Connectors of this kind are subject to additional requirements covering design, security and testing. The interactive apps themselves are powered by an open-source extension to the Model Context Protocol named MCP Apps.